The Plugins page in Claude replaced the Skills, Connectors, and Plugins tabs without removing what users already had, according to Anthropic's Claude changelog. The entry puts it in one sentence: "What you've already installed stays installed." Anything installed before the three tabs became one page therefore remained installed after the change.